**My impression was that the `"default"` refusal fallback is a Fable-only thing. We mix Opus and Sonnet models in C#. Can those use it?**

They can. The `"default"` server-side refusal fallback, which re-serves a declined request on a recommended model when the refusal's category has one, works with these models:

- `claude-fable-5-2`, `claude-fable-5-1`
- `claude-opus-5-6`, `claude-opus-5-5`, `claude-opus-5`
- `claude-sonnet-5-6`, `claude-sonnet-5-5`

In the Anthropic C# SDK, set both of these on the beta messages call:

```csharp
Fallbacks = new Default(),
Betas = ["server-side-fallback-2026-07-01"],
```

The feature is a beta and is opt-in, and including it by default is the recommended setup for the models listed. Check your platform too: it is documented only for the Claude API and Claude Models on Google Cloud (Anthropic managed).